WebKit on iOS omits the `Referer` header on cross-origin subresource requests as part of its tracking prevention, as recorded in WebKit bugs 206521 and 179053. The behavior applies in Safari and also in the Claude iOS app, which renders an MCP App inside a `WKWebView`. As a result, a server that requires a `Referer` before allowing a request rejects the MCP App's iOS traffic, even though the same app works elsewhere.